**Q: We run Claude Code through Google Cloud, and it used to spin through retry after retry when my credential expired. Now the error shows up quickly. Is something misconfigured?**

The faster error is intended. For an expired or missing Google Cloud credential on Google Cloud's Agent Platform, Claude Code discards its cached credentials, retries up to two times, and then reports the error so you can re-authenticate right away. The long wait you remember is from before v2.1.228, when Claude Code retried a failing Google Cloud credential through the full retry budget.

AWS credentials that fail to load on your machine get the same handling: Claude Code drops the cached credentials, retries up to two times, and reports the error. The matching error topic is "Could not load AWS or Google Cloud credentials".